A clinical professor in Chicago has just installed Anthropic's Claude for Law School Clinics plugin and wants to know whether its deadline sanity checks will work for her Illinois cases on day one. They will not work yet. In the claude-for-legal GitHub repository, the file `legal-clinic/references/plausibility-bands/IL.md` is only a placeholder structure for Illinois plausibility bands, the typical ranges that show whether a deadline looks reasonable. The file describes itself as "a starting structure" and addresses the supervisor directly: fill in the typical ranges and the citations before relying on `/legal-clinic:deadlines` plausibility checks for Illinois matters. Her first job is therefore to open that file, replace the placeholders with ranges she has confirmed, and supply the governing citations.